**Q: Say my agent has four tools and a long system prompt. For one Claude Managed Agents session I want a fifth tool. How much must I repeat in the override?**

Repeat the four tools and leave the prompt out. In an `agent_with_overrides` object, an omitted field is inherited from the agent version you reference, so `system` comes along untouched. A field you supply replaces the agent's value entirely, with no merging, so `tools` must hold all five entries. In Python, where `existing_tools` is the list of four tool definitions:

```python
session = client.beta.sessions.create(
    agent={
        "type": "agent_with_overrides",
        "id": agent.id,
        "tools": existing_tools + [extra_tool],
    },
    environment_id=environment_id,
)
```

Sending `[extra_tool]` alone would replace the list, and the session would not get the other four tools.